A property management company's maintenance agent relies on saved notes about each building. After denying `aws-external-anthropic:Delete*` and `Create*` on an import job's role, the developer still sees notes disappearing and new ones appearing.

The cause is how Claude Platform on AWS maps memory stores to IAM. Writes to an individual memory, and redaction of a memory version, fall under `UpdateMemoryStore`. They do not map to `CreateMemoryStore` or `DeleteMemoryStore`. The routes involved are:

```text
POST   /v1/memory_stores/{id}/memories
POST   /v1/memory_stores/{id}/memories/{id}
DELETE /v1/memory_stores/{id}/memories/{id}
POST   /v1/memory_stores/{id}/memory_versions/{id}/redact
```

A `Delete*` deny therefore leaves memory deletion and version redaction open, and a `Create*` deny leaves memory creation open. Denying `aws-external-anthropic:UpdateMemoryStore` blocks these routes for the import job.